**When a company account has file sending switched off**

An operations coordinator at a logistics firm uses Claude through her employer's Team plan. At home, on her personal Max plan, she can ask Claude to send files to a connected app, but at work the feature is not on. She wants to know who can change that.

An owner can. Claude's connector file transfers, which let users send files to supported connected apps and save files from those apps, stay off on Team and Enterprise plans until an owner turns them on. Pro, Max, and Ultra plans have them on, which accounts for the difference between her two accounts.

The coordinator's next step is to ask an owner of the firm's Team plan to turn file transfers on. Someone at a company on the Enterprise plan would follow the same route.